Which policies describe retention and compliance controls for Claude depends on who the data processor is. When the cloud provider fills that role, the provider's data retention and compliance policies are the place to find its equivalents of Anthropic's zero data retention (ZDR) and HIPAA readiness. Two platforms fall in this group: Claude Models on Google Cloud (Google managed) and Amazon Bedrock.